Every Monday, a sports league's scheduling assistant asks Claude to write fresh code that checks fixtures for venue clashes. The developer sees slightly different code each week and waits while it is generated. Since Claude can write the checker, storing one seemed pointless.

An Agent Skill, a `SKILL.md` instruction file packaged with supporting files, can include pre-made utility scripts, and doing so pays off even when Claude could write the code itself. There are four benefits:

- Reliability: a pre-made script is more reliable than generated code.
- Token savings: the code does not need to be included in context.
- Time savings: no code generation is required.
- Consistency: each use behaves the same way.

The developer writes the clash checker once, adds it to the Skill's files, and has the instructions tell Claude to run it for each week's fixtures.